Beatriz prepares monthly adoption numbers for her company's Anthropic organization using a Rust reporting job. Her manager wants to see how many tagged requests each person made, and she has been matching plugin rows by hand because she had no identifier to join on.

Version 0.2.0 of the Anthropic SDK for Rust, released on 2026-12-16, added both pieces. The analytics users report gained each user's tagged request count, and organization plugin analytics gained plugin IDs. With that version her job can read the count per user and key its plugin rows by ID.

Part of her company reaches Claude through Amazon Bedrock, and one more addition concerns that platform: version 0.2.0 added IAM user and root user caller types for Amazon Bedrock. Any code of hers that handles caller types should account for those two.